# Worked example: reading a page of role permissions

An administrator at a Claude Enterprise organization (the RBAC Roles API serves no other kind) calls the Claude API's List RBAC Role Permissions endpoint, part of the beta API reference, and receives this page:

```json
{
  "data": [
    {
      "action": "capability_access_all",
      "resource": {
        "organization_id": "3c4f5e6d-7a8b-49c0-9d1e-2f3a4b5c6d7e",
        "type": "organization"
      },
      "type": "rbac_role_permission"
    }
  ],
  "has_more": true,
  "next_page": "eyJjdXJzb3IiOiAicmJhY19yb2xlXzAxIn0"
}
```

The single entry in `data` is a `BetaRBACRolePermission`. Its outer `type` is the constant `"rbac_role_permission"`, its `resource` says what the permission applies to, and its `action` says what is granted there. Because the set of possible actions depends on the resource kind, the administrator checks the resource first.

Here the action is `capability_access_all`, a blanket mode that grants every product-feature entitlement except `inference_hooks_inspection`. The role has that entitlement only if a separate row grants it. The blanket row also provides no model-access entitlements.

Whether such a separate row exists cannot be settled yet, since `has_more` is `true`. The administrator repeats the request with the opaque `next_page` string as the `page` query parameter: `?page=eyJjdXJzb3IiOiAicmJhY19yb2xlXzAxIn0`.

Suppose the second page holds two more rows and `has_more` is `false`. One row is a `connector_tool` grant with the action `always_allow`, which is one of the two tool-access actions (the other is `use`). The other is a `connector_scope` grant with the action `grant`, so the role may receive the named OAuth scope when tokens are minted for that connector. No row names `inference_hooks_inspection`, so the role lacks it.